Every failed start of a car rental company's fleet-pricing agent currently sends the same alert: "job did not run." The on-call engineer wants to know which failures need action and which resolve themselves.

In Claude Managed Agents (beta), a scheduled deployment records each trigger attempt as a deployment run. A failed run includes an `error` with a `type` stating why session creation was rejected and a `message` with detail. Examples of the type:

- `session_rate_limited_error`: recorded immediately with no retry, and the schedule tries again at the next occurrence.
- `environment_archived_error`: the environment is archived, and the deployment is paused.
- `agent_archived_error`: recorded when the agent references an archived subagent, which also pauses the deployment.

The engineer routes alerts on `error.type` and puts `error.message` in the alert text, for instance ``environment `env_01abc` is archived``. These three types are examples, so the handler needs a default branch for others.